**Q: Which slash commands come with the `data` plugin from knowledge-work-plugins?**

Anthropic's Data Analyst plugin (`data` in anthropics/knowledge-work-plugins) provides six slash commands: `/analyze`, `/explore-data`, `/write-query`, `/create-viz`, `/build-dashboard` and `/validate`.

A slash command is typed at the start of a message, followed by the request. One example from the plugin's README looks like this:

```
You: /explore-data users table
```

In brief, `/analyze` answers data questions, `/explore-data` profiles a dataset, `/write-query` writes SQL, `/create-viz` creates visualizations with Python, `/build-dashboard` builds interactive HTML dashboards, and `/validate` QAs an analysis before it is shared.